**`control_failed` in the daily Security posture comparison**

`control_failed` marks an attestation as Failed. When your newest stored `attested`, `changed`, or `renewed` activity carries it and the Compliance API's Security posture endpoint shows `attestation` `null`, the verdict is Expected for `status` `failed`, for any status the automatic check gives, or for `not_attested` from the end date (`review_date`, in UTC) on. Act once when `status` leaves `failed` from that date. If instead `status` is `failed`, `current_value` is `null`, and your newest activity is absent or not `control_failed`, your store lacks a Failed attestation: follow the placeholder rules, acting once when `status` leaves `failed`.